Scaling to zero and waiting for the pods is only part of stopping some installs of a Claude Enterprise MCP tunnel stack.

```bash
kubectl -n mcp-tunnel scale deployment/mcp-tunnel --replicas=0
kubectl -n mcp-tunnel wait --for=delete pod --timeout=330s \
  -l app.kubernetes.io/instance=mcp-tunnel,app.kubernetes.io/component=gateway
```

This shortened form drops the trailing `&&` and `helm uninstall`, so one action remains after the pods are deleted. With `kubectl apply`, delete the resources in this install's manifests from the cluster. With Argo CD, delete this install's Application, and note that automated sync needs to be off before the commands run.